A snapshot of what a security control showed at the time someone attested to it can be part of what Anthropic stores for the Security posture page in claude.ai. This happens only in some cases, and it concerns automatic or information-only controls: the control's current value is copied at the moment of attesting. Anthropic keeps that copy among the fields of the Security posture attestation, the structured part of the record, and not in the comment, which is the person's written answer.